**Q: Our MCP client talks to new servers and some fairly old ones. An extension we use just got promoted to core, so I was going to delete it from our advertised capabilities. Safe?**

Keep it for as long as your client supports older protocol revisions. Promotion of a Model Context Protocol extension into the core specification takes effect in one specific protocol revision, call it R. Only requests declaring R or later get the feature as core behavior regardless of advertisement.

For revisions earlier than R, the feature remains an extension, and the rules in force are those of the extension's final revision. A client that supports those earlier revisions should therefore continue to list the extension's identifier in its `extensions` capability field. Leaving it listed changes nothing for R and later, where the feature is core whether advertised or not.